**Comparing the four Claude certifications**

The Claude Certification Program has four role-based credentials. Three of them were new in Anthropic's announcement of July 23, 2026, which described the expanded set as spanning the full team a customer needs to deploy AI.

| Credential | Status on July 23, 2026 | Intended for | What it covers |
|---|---|---|---|
| Claude Certified Associate: Foundations | New | Anyone working on Claude-related projects, including consultants, project leads, and business and technical experts | Practical, everyday use of Claude |
| Claude Certified Developer: Foundations | New | Engineers building applications with Claude | Training on the Claude API, tool use and agent development |
| Claude Certified Architect: Foundations | Existing | Solution architects | Designing and building agent systems with Claude |
| Claude Certified Architect: Professional | New | Work at the scale of large enterprises | Integration architecture, governance and evaluation |

Each name has two parts: a role (Associate, Developer or Architect) and a level (Foundations or Professional). Three of the credentials sit at the foundation level. Architect: Professional is the advanced one, and Architect is the only role among the four credentials that appears at both levels.

The levels also set an order. Every path through the program begins with a foundation-level certification and advances to the professional level. Completed certifications are recognized with partner badges, which show demonstrated expertise in a specific product area.

The broadest audience belongs to the Associate credential, which is not limited to people who write code. The Developer and Architect credentials are narrower: the first is for engineers who build applications, while Architect: Foundations is for solution architects who design and build agent systems.